**Three error wordings that make Claude Code drop effort**

An unmodified upstream `400` is all an LLM gateway must return for Claude Code to recover from a refused effort setting, provided the message takes a recognized form. It can state that the model doesn't support the effort parameter, pair the field name with `Extra inputs are not permitted`, or, on v2.1.310 or later, open with `Unexpected value(s)` listing `effort-2025-11-24` for `anthropic-beta`. One resend follows, and requests for the same model omit `output_config.effort` and its beta value until Claude Code exits. An `ANTHROPIC_BETAS` entry listing that value defeats the recovery.